**Q: My agent has several scheduled things set up, and when one fires my host app can't tell which. Does the Claude Agent SDK for TypeScript expose that anywhere?**

It does from version 0.3.307. Look at the `started` frame of `command_lifecycle`. That release added `wakeup_source` to the frame for a scheduled wakeup or a scheduled task, so that a host can tell which one fired. It also added `scheduled_for`.

The two fields have different scopes. `wakeup_source` covers both wakeups and tasks, while `scheduled_for` was added for a wakeup only, so don't rely on it for a scheduled task. The capability tied to these fields is `lifecycle_wakeup_source_v1`.